After running a tool that Claude requested through a `tool_use` block, an application has to hand back more than the result. The Claude API requires all of the reasoning from the unfinished turn, meaning each of its thinking blocks. The way to satisfy this is to put the response's `content` into `messages` untouched and in one piece, as one assistant message, which is also the general method for returning thinking blocks.